Watching the `review-notices/` prefix of an Enterprise Frontier Safeguards (beta) Case bucket can miss some of what Anthropic tells you about your Safety Cases or your whole organization, because only some of those messages become files. The complete list comes from the Safety Cases API. Files that do arrive are stored as `review-notices/<id>.json` in Amazon S3 and stay unchanged after Anthropic writes them. Each of these messages, whether a request to respond, a warning, or a question, is a Safety Notice.